**Q: My host occasionally disconnects and reconnects to a process that's still running. How does it learn which background tasks are still going? I'd hate to rebuild that from old events. We're on the Claude Agent SDK for TypeScript.**

You don't need to rebuild it on version 0.3.239 or later. Starting with that release of the Claude Agent SDK for TypeScript, a repeated `initialize` on a running process is followed by a `background_tasks_changed` snapshot of the live background tasks. It was added so that reconnecting hosts see work that is still running. After your host sends `initialize` again, listen for that `background_tasks_changed` message and refresh your task list from its contents.